After a GitHub organization is unlinked and later linked again, one setting has to be switched back on by the user, because the unlink turned it off and the relink leaves it off. That setting is the organization's All repositories option in Code Review, and this behavior dates from Claude Code version 2.1.319.